Development setup for the Computer Use Demo, a quickstart in Anthropic's `anthropics/claude-quickstarts` repository, takes three steps. The contributor first creates and activates a Python virtual environment, using the activation command that fits Unix or Windows. Next come the development dependencies from `dev-requirements.txt`, and last the pre-commit hooks, which run automated checks before commits.

```bash
python -m venv .venv
source .venv/bin/activate  # On Unix
# or
.venv\Scripts\activate  # On Windows

pip install -r dev-requirements.txt
pre-commit install
```